# Ambient presence: how Claude Tag reads a channel, and when it stops

Claude Tag is Claude working in Slack, and it posts in two ways that the display name tells apart. The name **Claude** alone marks a reply from its ambient presence in the channel, which includes replies nobody asked for. A name with a bracketed task description, such as `Claude [summarizing customer feedback]`, marks a working session handling that task in its thread. The bracketed text is different for every task.

Each channel has a **How Claude participates** setting. Under its default option, **Respond automatically**, Claude reads the channel's messages and replies to those it judges warrant a reply. That reading can lapse. Unless the channel is attached to on-call, Claude can stop reading top-level messages, and messages in threads it isn't part of, for either of two reasons:

* **Message volume.** Claude counts messages posted since its own last post in the channel and can stop when the count gets high enough.
* **Inactivity.** Claude can stop if it hasn't posted or been @-mentioned there for a while.

No notice appears in either case.

A person's `@Claude` mention reaches Claude in both situations, and reading resumes once Claude posts its reply. A mention inside another app's or bot's message does the same, except in the cases that block a bot's reply: **Respond automatically** is off, or the channel is a Slack Connect channel shared with another company.

A lapse in reading is different from a channel set to mention-only. Answering a mention leaves **How Claude participates** as it was. If unprompted replies stay absent after Claude answers, look at the channel's Configure page, and if it shows **Only when @-mentioned**, change it to **Respond automatically**.